**Q: I keep seeing a "Meeting Automation" guide mentioned alongside the Zoom plugin for Claude. What does it actually cover?**

A: It is a use-case guide inside the Zoom plugin, a partner-built Claude plugin in Anthropic's knowledge-work-plugins repository on GitHub. The plugin as a whole helps with planning, building and debugging Zoom integrations. The Meeting Automation guide handles one job within that: managing meetings programmatically through the Zoom REST API, without manual intervention. It names four kinds of work, which are creating meetings, updating their settings, managing participants and deleting meetings. Its examples include a `curl` quick start for creating a meeting and JavaScript functions built on `axios` for recurring meetings, co-hosts and registrants. The file is `partner-built/zoom-plugin/skills/general/use-cases/meeting-automation.md`.